**I turn on `disable_parallel_tool_use` only after spotting multiple calls. Why does nothing change?**

*Booking agent on the Claude API. When a response has two `reserve_seat` calls, my code adds the setting to the following request.*

By then it's too late for those two calls. The setting isn't retroactive: placed on a later request, it has no effect on tool calls returned earlier in the conversation.

`disable_parallel_tool_use` has to be present on the request that returns `tool_use`, meaning the request whose response contains the calls you want to control. For your agent, add it before the booking step rather than in reaction to it. The two calls you already received each still need their own `tool_result`.